Two things puzzle Kwame, a release manager. One pull request has an approval check whose title says Withheld, and another, aimed at a release branch, has no approval check at all. His repository is still in the trial setting where that check normally ends neutral.

Both cases are known behavior of Claude Approvals in observe mode, the mode in which the **Claude Approvals** check ends neutral and GitHub counts it as passing.

A title that says Withheld means Approvals is holding back a passing check. One possible reason is that another open pull request has the same latest commit. Kwame opens the check's summary, which says what clears it.

The missing check follows from the target branch. In observe mode, no check appears on a pull request that targets a branch other than the default, unless that pull request changes a policy or classifier file.